**Q: I want the Claude API's reply itself to be JSON with fields I define. Do I have to set up a fake tool for that?**

No, structured outputs is the feature for this. It gives you a response that follows a JSON schema, which you send in the request's `output_config.format` field with the type `json_schema`:

```json
{
  "output_config": {
    "format": {
      "type": "json_schema",
      "schema": {
        "type": "object",
        "properties": { "city": { "type": "string" } },
        "required": ["city"],
        "additionalProperties": false
      }
    }
  }
}
```

This schema describes an object with one required string property, `city`, and no additional properties. Once the response arrives, check `stop_reason`. If it is `end_turn`, the JSON is in the last `text` block. Any other stop reason means the JSON can be missing or incomplete.